Max plan subscribers using Claude Code found fast mode on Claude Opus 4.8 set as their default as of May 28, 2026. For long-running tasks, more users received access that day to Auto mode. Anyone wanting to lay out an agentic plan with multiple steps and then execute it had a new research preview feature in Claude Code too, named Workflows.